Travel information changes constantly: prices fluctuate, attractions update their hours and conditions vary. An answer drawn only from a model's older training data can therefore be out of date, especially on what a trip costs, the weather in a given season, recent reviews and travel advisories. The Claude app addresses this with Web Search, which has Claude gather current details from several sources. It is a chat bar toggle, absent from the new Claude experience, where searching happens as needed.